Past wording of an agent's note lives in memory versions, the immutable snapshots that build up for the lifetime of the parent memory in a Claude Managed Agents memory store (public beta). You reach them through the version endpoints, `memory_versions.list` and `memory_versions.retrieve`. Fetching the memory itself will not help when you want an older state, since `memories.retrieve` gives back the current head every time, however many versions came before it.